**`{ deny: reason }` for a resumed subagent run**

`{ deny: reason }`, returned from a Claude Code mod's `agent.spawn` hook, refuses a run in which a finished or stopped subagent would start again. The run doesn't start, and the subagent stays as it was. When a `SendMessage` tool call asked for the run, Claude reads `a plugin declined the resume:` followed by the reason as that call's result. Claude Code ignores changes passed to `next` for a resumed run, such as a different `model`. The event for resumed runs requires v2.1.299 or later.

```js
return { deny: reason }
```